Names that start with something other than a letter or digit, or that use characters outside a-z, A-Z, digits, `.`, `_` and `-`, stop Claude Code from installing plugins. If the offending `name` belongs to a marketplace entry, `claude plugin validate` reports an error that the plugin cannot be installed. If it belongs to the marketplace, the error says plugins from that marketplace cannot be installed. Renaming fixes either case. The rule covers both halves of the plugin id, `plugin@marketplace`.